"No changes recommended" is a finding that `/claude-api latency-optimize` reports when the evidence points that way. The claude-api skill's latency workflow counts it as a result of examining a Claude API application. It sits beside a second null result, "can't tell", which is used when the measured difference between the current setup and a change lies inside the noise. Both belong to the fixed ground rules, so they hold however the user prefers to work.